**Choosing a session mode by how long the conversation must last**

If a conversation has to outlive the process, the Claude Agent SDK can pick it up from a transcript on local disk, not on Anthropic's servers, which means the same machine is required. Save the session ID from the run's `ResultMessage` and pass it later as `resume=session_id`. If follow-up turns happen within one running Python process, simply send them through a single open `ClaudeSDKClient`:

```python
async with ClaudeSDKClient(options=options) as client:
    await client.query("Lunch with Acme, $47")
    async for _ in client.receive_response():
        pass
    await client.query("What about $90?")
    turn2 = [m async for m in client.receive_response()]
```